Workspace-per-tenant is the design to follow when building a multitenant platform on Claude's Skills API. Each tenant receives a separate workspace, and the custom Skills (uploaded Agent Skills) stored there get hard isolation from those of all other tenants. One caution applies to Claude Platform on AWS and Claude Models on Google Cloud (Anthropic managed): the cloud provider's IAM controls workspace access there, so review those access rules before counting on workspaces to separate tenants.